**Connectors in the Claude apps**

Connectors give Claude access to a person's tools and data. The places they reach include Google Drive, GitHub, Slack, Microsoft 365, and any MCP server. In the Claude apps, a connector is the feature to pick when the request is about visibility into existing material: someone wants Claude to see their files, their Slack messages, their calendar, or their codebase.